Read and list endpoints of the Plugins API, such as `GET /v1/organizations/plugins`, normally keep succeeding while a Claude Enterprise organization's customer-managed encryption key is unavailable. The response carries `null` in the five encrypted fields: `display_name`, `description`, `manifest_version`, `release_notes`, and `components`. Every other field comes back with its usual value.